A 1.1x multiplier is what restricting inference to the US adds on Claude Models on Google Cloud (Anthropic managed), matching the multiplier on the Claude API. Only the multiplier is known to match; the platform's per-token prices should not be assumed to equal first-party ones. The restriction comes from a field sent with every request that needs it, rather than from a regional endpoint, since the location remains `global`. That field is `inference_geo: "us"`.